A sales manager wants one account list shared across two teams, with each rep getting the accounts they own. In the Common Room plugin's prospect skill, this is a team segment, and Claude is told to gather several answers before creating it.

Claude asks which teams the segment is for and which owner field matches records to reps. It also asks whether to pin the segment to each assignee's Home and whether to pin it to their "My segments". The tool needs both of those answers, so the manager has to decide on each. Claude then sets `personaIds`, `assignment`, `addToHome` and `addToMySegments`. As with every save in this skill, nothing is segmented without the seller's approval.